**Letting Claude read a repository from Slack without pushing**

An admin may want Claude to read a repository from Slack while having no ability to push or comment. For repositories on github.com, that option was added on December 9, 2026, with Claude Code 2.1.341. It is the read-only level, which appears in the admin settings of Claude Tag.